Warnings collected at the bottom of a payroll sheet get skipped, so Anthropic's payroll-prep skill, part of the Small Business plugin, attaches each flag to the person it is about. In the skill's sample, the flag appears directly under Marcus Reyes's regular, overtime, PTO and gross lines:

```
  FLAG  Thursday 3/12 — clocked in 6:40 AM, no clock-out. Hours unknown.
```

This layout, one block for each person with that person's flags included, is what the skill's run sheet format calls the per-person block.